**Can an application count on receiving every async report?**

No. With async tools on the Claude Messages API, where slow tool results arrive after a first `status: "running"` answer, nothing fully prevents Claude from writing a few sentences and following them with a `wait` call, which on some models keeps them out of `text` blocks. A developer can only improve the odds, by offering a send-to-user tool and by answering `wait` calls with the recommended text. The second measure depends on the model, and its benefit is smaller on Claude Fable 5 than on the others.